Whether customer data goes into training Claude has a stated default answer for commercial deployments: it does not. By default, Anthropic says, data that customers provide through such deployments is not used to train the model. This commitment is published on the Claude Platform page, labelled "Your data stays yours".